`scopes` is a space-separated string in the `inferenceIdpOidc` object, which Claude Desktop on third-party (3P) has used since version 2.7032.0 to describe an OpenID Connect identity provider. When it is unset, the browser sign-in requests `openid profile email offline_access`. Setting it changes who is responsible for `offline_access`: in ID-token mode, where `bearerTokenType` is `id_token`, the app does not add `offline_access` to scopes that you set. Include it yourself, or users sign in again each time the token expires.